Sofia manages agent definitions from a config file. She deleted the line that controls how hard the model works, expecting an existing agent to return to its original behavior, yet the old value stayed. The explanation lies in how Managed Agents, in beta on the Claude API, treats a missing `effort` field in the `model` config object.

On creation through `POST /v1/agents`, leaving `effort` out resolves to the default for the chosen model:

```json
{"name": "doc-summarizer", "model": {"id": "claude-sonnet-5-6"}}
```

On update, leaving it out keeps whatever value is already stored. An agent created with `"effort": "max"` therefore remains at `max` after an update that omits the field. Sofia fixes her file by stating the level she wants, such as `"effort": "medium"`. Create requests need `managed-agents-2026-04-01` in the `anthropic-beta` header.